**Identity source in Claude's auto-connect setup**

**Identity source** is the choice in Claude's auto-connect setup that decides who issues the identity assertions for Enterprise Managed Auth (Team and Enterprise plans). Its options are **IdP-managed**, meaning identity provider-issued, and **Claude-issued**. The setup opens from the connector through **Set up** on the **Auto-connect** row, which sits on the **Configuration** tab when the connector has tabs. With **IdP-managed**, the first step under **Setup guide** covers registering Claude and the connector in Okta.